**Q: Confused about terms in the Claude API. Is `adaptive` one of the effort levels? And aren't effort and thinking basically the same dial?**

No on both counts. `adaptive` is a thinking type, and it doesn't belong among the effort levels. Thinking is the work Claude does before it gives its answer, and with adaptive thinking Claude determines per request whether to do that work. Effort has a wider reach: it sets how many tokens Claude spends on the entire response. The two are easy to mix up because they interact, as effort includes how often Claude thinks and how deeply. To keep them apart, remember that `high` is an example of an effort level, while `adaptive` describes thinking.